# Questions from a security reviewer about the unified Claude experience

The unified Claude experience merges Chat and Cowork for Claude Enterprise organizations through the setting Chat and Cowork unified.

**What is the record of a member's work?**
The conversation. Chat history, sharing, export, the Compliance API, and the organization's data retention setting all operate on it.

**How long is it kept?**
Conversations, along with the cloud sessions started inside them, follow member deletion or the custom retention setting. That setting has a 30-day minimum.

**Does custom retention reach everything?**
No. Four things fall outside it: standalone Cowork cloud sessions, scheduled task runs, Cowork history stored on a member's computer, and the memory of members who have left the organization.

**Is there a new login to govern?**
There is no separate sign-in. SSO (SAML/OIDC), SCIM provisioning, and tenant restrictions apply to the unified experience.

**Who enforces connector rules once Claude is working in the cloud sandbox?**
Anthropic does, from outside the sandbox, on every remote connector call. This covers the Blocked and Needs approval policies as well as per-role restrictions.

**Are any organizations excluded?**
Yes, for now. An organization with customer-managed encryption keys, the HIPAA-ready configuration, or zero data retention for Claude Code does not yet have the unified experience available and stays on its current configuration.